**The request errored, and Claude is still answering**

*Q: I sent one update that turned Claude off in a Slack channel and also changed another setting. The second value got rejected. Surely the "off" part went through?*

It didn't. The Claude Tag API, a beta for Claude Enterprise organizations, never applies part of an update. When it rejects one setting for a Slack channel or workspace, it stores none of the settings in that request, so your `enabled` change was dropped along with the bad value.

Either fix the rejected setting and resend both, or send `enabled` alone to get Claude off first. In Python:

```python
client = anthropic.Anthropic()

channel = client.beta.organization.claude_tag.slack_channels.update(
    "slch_011CZkZmRt4vNq8sHbYw2KdX",
    settings={"enabled": False},
)
```